**The two halves of 153.61.208.0/20 and their traffic**

`153.61.208.0/20`, an outbound range Anthropic sends requests from, splits into two smaller ranges. `153.61.208.0/21` is listed for file downloads. `153.61.216.0/21` is listed for Git hosts, connectors, webhooks, inference hooks, encryption key services, identity federation, OpenTelemetry trace deliveries and Claude Tag's connected services. Any of these kinds of traffic may instead come from `160.79.104.0/21`, and the list is not exhaustive. On Claude Platform on AWS, OpenTelemetry trace deliveries use other addresses, which can change.